The `pattern` is the cause of a history edit stated in the Claude API's own words, and it is the first of four items to note for each finding in a preserved-thinking audit, a search for edits that invalidate replayed `thinking` blocks. The other three are the site in the code, the traffic class on which the edit occurs, and whether it is deliberate or accidental. All four are recorded for every verdict from a diff of request pairs and for every confirmed lead.